**Synchronous `SessionStart` hooks and your first prompt in Claude Code**

Synchronous `SessionStart` hooks hold back your prompt in a Claude Code terminal session. After you start such a session, or run `/clear` in one, Claude Code waits for those hooks to complete before sending the prompt, so that Claude has the context they supply. Press `Esc` during the wait to pull the prompt back into the input. One exception applies: when a plugin finishes loading after the session has started, the prompt can reach Claude without context from that plugin's hooks.